**When retrying a scheduled task is the right response**

Some problems with a Claude Code cloud scheduled task, a research preview feature, call for a retry: either press **Run now** or let the next run arrive. That advice covers the **History** warning "The last run didn't start because of a problem that's usually temporary." It also covers a run that leaves no session behind to open, which **History** describes with the words "The last run failed."